**A coworker says the caveats about Claude and images don't matter for us since we only send PDFs. True?**

Your coworker is mistaken. PDF support on the Claude API relies on Claude's vision capabilities, and each page of a PDF is processed as an image. Because of that, PDF requests are subject to the same limitations and considerations as any other vision task.

In practice, the guidance on Claude's vision limitations belongs on your reading list even if you never send a standalone picture. Whatever it says to watch for with images is also something to watch for when you ask Claude about a PDF's charts, tables, and pages.